An agent in an NVIDIA OpenShell sandbox of the claude-quickstarts demo for Claude Managed Agents may be able to stop its own work item and to post events other than tool results to its own session, up to whatever its credential allows. This follows from the layout: the agent executes arbitrary bash under the same user as the worker, and the worker keeps the credential in memory. The demo's README accordingly advises assuming that the agent can read that credential, the session token.